"What goes in the ID field, the folder's name?" asks a developer at an auction house, who has just uploaded the firm's lot-description rules for Claude and now needs to call them from a cataloguing tool.

The upload is a custom Agent Skill, a folder of instructions, scripts, and resources managed through the Skills API. Custom Skills are addressed by a generated ID, not a short name. In the Messages API request, the `container.skills` entry takes `type` of `custom` and a `skill_id` shaped like `skill_01AbCdEfGhIjKlMnOpQrStUv`. The `version` field is optional and holds `latest` or a version ID shaped like `skver_01AbCdEfGhIjKlMnOpQrStUv`. In Python, with the auction house's real ID substituted:

```python
container={
    "skills": [
        {
            "type": "custom",
            "skill_id": "skill_01AbCdEfGhIjKlMnOpQrStUv",
            "version": "latest",
        }
    ]
},
tools=[{"type": "code_execution_20250825", "name": "code_execution"}],
```

The code execution tool shown in `tools` is required.